# Lab: one federation rule per repository, generated in a loop

Three repositories in the `my-org` GitHub organization need their main-branch deploys to reach Claude Platform without stored API keys. Workload Identity Federation (WIF) handles this with federation rules. Each rule (`fdrl_...`) links an issuer to a service account, and a JWT from that issuer that satisfies the rule's `match` can mint a token acting as the `target`.

This lab assumes the GitHub Actions issuer and the service account exist, and that `ANTHROPIC_AUTH_TOKEN` holds an `org:admin` OAuth token. It uses the Python SDK.

```python
import re
import anthropic

client = anthropic.Anthropic()

for repo in ["billing", "search", "my-repo"]:
    name = f"gha-deploy-{repo}"
    assert re.fullmatch(r"[a-z0-9-]+", name) and len(name) <= 255

    rule = client.organization.federation.rules.create(
        name=name,
        issuer_id="fdis_01ABCDEFabcdef0123456789XY",
        match={
            "subject_prefix": f"repo:my-org/{repo}:ref:refs/heads/main",
            "claims": {"repository_owner": "my-org"},
        },
        target={
            "type": "service_account",
            "service_account_id": "svac_01ABCDEFabcdef0123456789XY",
        },
        workspace_id="wrkspc_01JwQvzr7rXLA5AGx3HKfFUJ",
        oauth_scope="workspace:developer",
        token_lifetime_seconds=600,
    )
    print(f"{rule.id}: {rule.name}")
```

**Why the name varies.** Rule names must be unique among rules in the organization, match `^[a-z0-9-]+$` and run 1 to 255 characters. A repository called `Search_API` would fail the check and need a rewritten name such as `search-api`.

**Why `workspace_id` is there.** Creation requires it, or `applies_to_all_workspaces: true` in its place. More workspaces can be added afterwards with `POST` on `/v1/organizations/federation_rules/{rule_id}/workspaces`.

**Check and clean up.** Call `client.organization.federation.rules.list(issuer_id="fdis_01ABCDEFabcdef0123456789XY")` to see the new rules; leaving out `issuer_id` lists rules for every issuer. Remove a practice rule with `client.organization.federation.rules.archive("fdrl_...")`. To correct one instead, send `POST` to `/v1/organizations/federation_rules/{rule_id}`.